**Q: Claude platform, beta Connector Requests API. How do I look up the request for a single connector?**

Use the Get Connector Request endpoint, which retrieves the organization's Connector Request for one directory connector. A Connector Request covers members' requests for a directory connector, and you identify it by that connector's ID, the `directory_connector_id` path parameter:

```
GET /v1/organizations/connector_requests/{directory_connector_id}
```

Replace `{directory_connector_id}` with the ID of the directory connector you care about. The path is the same as that of the list endpoint, `GET /v1/organizations/connector_requests`, with the connector's ID added, so the call returns one Connector Request rather than the organization's list.